Getting a secret that can call the Claude Enterprise Analytics API begins at https://claude.ai/admin-settings/api-access, which claude.ai lists as **API** under **Organization settings**. Signed in as primary owner, the person switches on **Analytics API**, goes to **Keys**, and clicks **Create key**. After a name is entered and `read:analytics` is chosen as the scope, clicking **Create** displays the secret, which should be copied into a secrets manager. The result is an Analytics API key.